# Turning extended thinking off in Claude Code

Claude Code runs with extended thinking on by default for models that support it. The Boolean setting `alwaysThinkingEnabled` therefore has only one value that does anything: `false`, which turns thinking off for every session. Writing `true` changes nothing. The key is valid in user, project, local and managed settings, although most people change it through `/config`.

```json
{
  "alwaysThinkingEnabled": false
}
```

What `false` achieves depends on the model and the provider.

Some models always think. For Opus 5.5, Sonnet 5.5, Haiku 5.5 and the Fable models, among others, the setting has no effect.

On third-party providers, Claude Code does not switch thinking off. It leaves the `thinking` parameter out of the request, which means that adaptive-reasoning models may still think.

On the Anthropic API, turning thinking off can change the effort level that is sent. Effort is the level that governs how deeply a model reasons. Some models, such as Opus 5, don't accept disabled thinking combined with a level above `high`. For models that Claude Code knows to have this limit, it sends effort `high` in place of the higher level.

For a single session, the environment variable `MAX_THINKING_TOKENS` takes precedence over the key. A value of `0` turns thinking off, subject to the same model and provider limits as `false`. A positive value turns thinking on, even when the file says `false`. On adaptive-reasoning models the number itself is ignored, so a positive value works there as an on switch and not as a size.